**procedure-coding ships without CPT data**

The `procedure-coding` skill in Anthropic's Claude for Healthcare plugin includes no CPT data by default, and neither does its `cpt_codes` connector. The skill's README gives licensing as the reason: CPT descriptors are licensed by the AMA (American Medical Association). The skill still assigns CPT codes as part of its scope, but the descriptor data is not bundled with the skill or the connector by default.